Priya manages the help desk at an online furniture shop. She wants support staff to see a shopper's browser live, and she asks her developer who should open the session, the staff member or the shopper.

The zoom-cobrowse-sdk skill, part of the partner-built Zoom plugin in the anthropics/knowledge-work-plugins GitHub repository, describes the most common production flow for the Zoom Cobrowse SDK as customer first, agent second. The customer, identified by `role_type=1`, is the person sharing a browser session, and that person begins:

1. The backend creates or records the session.
2. The backend returns a customer JWT, a signed token.
3. The customer SDK starts and receives a PIN.

The agent joins afterward with that PIN. The skill says this is the flow most teams implement first and the one users usually expect in demos.